The supplier bid and the selection record, the two records defined by the claude-for-manufacturing plugin's supplier-bid contract, are both internal. Nothing on either one goes to any supplier. The contract names three things in particular that stay inside: the prices, the other bidders' names and the ranking. It points to the plugin's `secret-config.md`, under *The outbound document check*, for this rule.